**Q: If `ANTHROPIC_PROFILE` has a typo, a Claude SDK just skips it, doesn't it? I remember our TypeScript service doing that.**

Your memory fits the TypeScript SDK before 1.0. That SDK, and the PHP SDK before 1.0, skip a missing profile. In current Claude SDKs, pointing `ANTHROPIC_PROFILE` at a profile that doesn't exist is an error, with no fall-through to other credentials.

`ANTHROPIC_PROFILE` names a profile, the saved settings and tokens that `ant auth login` in Anthropic's `ant` CLI stores and that SDK calls pick up. Before upgrading a TypeScript or PHP service to 1.0 or later, compare the variable's value with the output of `ant profile list`. Then correct the name, or create the profile with `ant auth login --profile <name>`.